`client.beta.agents.create` in the Python SDK defines a Claude Managed Agents (beta) agent. This call builds a code reviewer on `claude-opus-5-6`, declares the GitHub MCP server under the name `"github"`, and disables the `web_search` and `web_fetch` tools of `agent_toolset_20260401`. The `mcp_toolset` entry points to the server through that same name.

```python
agent = client.beta.agents.create(
    name="Code Reviewer",
    model="claude-opus-5-6",
    system="You are a code review assistant with access to GitHub.",
    mcp_servers=[
        {"type": "url", "name": "github", "url": "https://api.githubcopilot.com/mcp/"},
    ],
    tools=[
        {
            "type": "agent_toolset_20260401",
            "configs": [
                {"name": "web_search", "enabled": False},
                {"name": "web_fetch", "enabled": False},
            ],
        },
        {"type": "mcp_toolset", "mcp_server_name": "github"},
    ],
)
```